**A user deleted a chat in claude.ai. That's a 404 in the Compliance API now, right?**

*My sync job marks chats as user-deleted when the fetch returns 404.*

That logic won't catch them. A chat that a user deletes in claude.ai stays listed and readable through the Compliance API. Its `deleted_at` field is populated and its message content is no longer there, so `deleted_at` is the signal your job should read.

The 404s show up on what the chat contained. Attached files, tool-generated files and artifacts are usually deleted together with the chat, with some exceptions, so requests for those IDs will typically fail. A 404 on the chat itself has other causes: a hard delete through the Compliance API, removal by a retention policy, or an organization your key cannot read.